Weekly Deal Review is Step 4 of the deal-tracker skill in Anthropic's investment-banking plugin (anthropics/financial-services). It has Claude generate a summary for weekly team meetings with five items for each active deal:

1. One-line status update
2. Key developments this week
3. Upcoming milestones (next 2 weeks)
4. Blockers or risks
5. Action items for next week